**Worked example: a staged rollout with unready laptops**

An agency is deploying Claude Desktop for Claude for Government to its Windows fleet. A batch of x64 laptops still has hardware virtualization (Intel VT-x or AMD-V) turned off in firmware, so they do not meet the requirements for the virtual machine used by Cowork, the agentic workspace in Claude Desktop, and by Advanced file analysis in Chat. The desktop team wants to ship the app now and fix the firmware later.

**First move.** Before the app goes out, the team puts the laptop users in a directory group and asks a tenant administrator (an organization owner could also do it) to open Product availability and set **Claude Desktop home** to **Chat only** for that group. They then deploy a current version of the app.

**An analyst attaches a spreadsheet.** She adds an Excel file in Chat and finds that Claude can't read it. This is expected: reading attached Word, Excel, and PowerPoint files requires the virtual machine. Chat offers no preview of the file either, so she opens it in her own spreadsheet app.

**The analyst switches computers.** Her office workstation meets every requirement, yet Cowork is missing there too. **Chat only** follows the user account to every computer she signs in on, including ones that could run Cowork.

**Last move.** The team turns on virtualization in the laptops' firmware. Once the laptops meet the Cowork virtualization requirements, the administrator resets **Claude Desktop home** for the group.